One `rescue` clause can cover both an unreachable Claude API and an error response from it. Whether the connection could not be made or the API returned a 4xx or 5xx status, the exception from the Anthropic Ruby SDK descends from a common class, `Anthropic::Errors::APIError`:

```ruby
def ask(anthropic, question)
  anthropic.messages.create(
    max_tokens: 1024,
    messages: [{role: :user, content: question}],
    model: Anthropic::Model::CLAUDE_OPUS_5_6
  )
rescue Anthropic::Errors::APIError => e
  warn "Request failed: #{e.class}"
end
```